Agents that carry work through to completion, rather than only beginning it, are the end point of one session at Code w/ Claude 2026. To get there, the session reviews the capabilities now found in the model itself, shows the differences between model generations, and then demonstrates how those capabilities combine into such agents. The title of this session is "The expanding toolkit."